**Reading Anthropic Ruby SDK spans as console text**

A developer who has just added OpenTelemetry to a Ruby project can look at the spans that the Anthropic Ruby SDK produces by having each one printed to the console. Three pieces nest inside each other to do this. Innermost is the exporter, `ConsoleSpanExporter.new`. Around it goes the processor, `SimpleSpanProcessor.new`. Outermost is the call that adds the processor during `OpenTelemetry::SDK.configure`, namely `config.add_span_processor`. This setup belongs ahead of the first Claude API call to be traced.

```ruby
OpenTelemetry::SDK.configure do |config|
  config.add_span_processor(
    OpenTelemetry::SDK::Trace::Export::SimpleSpanProcessor.new(
      OpenTelemetry::SDK::Trace::Export::ConsoleSpanExporter.new
    )
  )
end

client = Anthropic::Client.new
```